`page` is an optional string query parameter of List Session Resources, the beta Claude API endpoint that lists a Managed Agents session's resources. It accepts an opaque cursor taken from the `next_page` field of a previous response, and it fetches the page that the cursor points to. When a response has `next_page` set to null, no more results remain.

```
GET /v1/sessions/{session_id}/resources?page=page_MjAyNS0wNS0xNFQwMDowMDowMFo=
```